Anthropic's Model Safety Bug Bounty Program requires every participant to sign a non-disclosure agreement, which protects the confidentiality of the Program and is a condition for joining. Two things may still be disclosed publicly. One is the existence of the Program. The other is the person's own participation as a selected participant. Other information related to the Program may not be disclosed without express permission.